**Q: I keep seeing `/gaps` mentioned alongside Anthropic's legal plugins. What is it, and where does it live?**

The `gaps` skill, invoked as `/gaps`, is part of the Regulatory Counsel plugin, which sits in the `regulatory-legal` folder of Anthropic's claude-for-legal GitHub repository. That plugin watches regulatory feeds, diffs new regulations against your policy library and surfaces gaps. The `gaps` skill is the open gaps tracker: it shows what has been flagged and not yet closed. Its own description reads "Open gaps tracker — what's flagged and not yet closed." According to the plugin's README, every output of the plugin is a draft for attorney review and not a legal conclusion.